**Cancelling an async call, but Claude's last response has a `wait` call I'm still holding. Ignore it?**

Don't ignore it. When you end an async tool call early on the Claude API and the last response in `messages` contains a `tool_use` block that has no result, answer that block in the same message as the `failed` result. A held wait call is the typical case, and its recommended answer is `A result arrived.`

```json
{
  "role": "user",
  "content": [
    {
      "type": "tool_result",
      "tool_use_id": "toolu_01",
      "content": "Job 12. This tool call was stopped before it finished. Its outcome is unknown.",
      "status": "failed"
    },
    {
      "type": "tool_result",
      "tool_use_id": "toolu_02",
      "content": "A result arrived."
    }
  ]
}
```

Here `toolu_01` is the async call and `toolu_02` is the wait call.